**I've switched Cowork to "Act without asking" for a cleanup job. Will it delete the old files without prompting me too?**

No. Permanent deletion is the one prompt that stays in place regardless of mode. Claude Cowork has two permission modes: "Ask before acting," the default, where Claude pauses before actions like sending an email, posting a message, or sharing a file, and "Act without asking," where it doesn't pause for those. In both, Claude always asks before permanently deleting a file, and that confirmation can't be skipped. Expect your cleanup task to stop and wait for your approval whenever Claude is about to permanently delete something.